Within Beauty Salon CRM by MakeBox, a plugin in the Claude marketplace, salon-no-shows deals with missed appointments. It has four jobs: listing the salon clients who missed a visit, noting who came and who did not, confirming tomorrow's visits, and writing a friendly message with a new time. A salon asking who did not show up is the typical occasion for it.